**Five steps from a draft prompt to a better one**

Improving a prompt for Claude systematically takes five actions in order: write a first draft, collect sample inputs into a dataset, run those inputs through Claude, have a grader score what comes back, and finally revise the prompt and go around again. Claude Academy's course on Claude with Amazon Bedrock presents this sequence as the typical prompt evaluation workflow, shortened to "prompt eval workflow". The collection of sample inputs is called the evaluation dataset.